Anonymized samples and synthetic rewrites are two ways, besides fetching by identifier, that `/claude-api build-eval` lets sensitive production data feed an eval of a Claude application. With an anonymized sample, the app's owner pulls the data and anonymizes it themselves. With a synthetic rewrite, each real input is turned into a synthetic one that keeps the shape and difficulty of the original while the identifying content is replaced. Rewrites are shown to the owner before they are used.